**Which error a developer sees when Claude apps gateway upstreams fail**

If a provider answers with a status the Claude apps gateway doesn't fail over on, the developer gets that response under its original status code. If all attempted providers fail over, priority decides: the last `429` comes first, then the last `401` or `403`, then the last `404`, then the last `501`. With none of those available, the gateway sends a `502` itself. Its count includes skipped `upstreams` entries and leaves out those whose `groups` list excludes the developer, and its text is `all upstreams failed (N attempted)`.